Getting verbatim text from a Claude Fable 5 agent onto the screen before the task finishes takes two ingredients. One is a system prompt instruction to use the tool, without which Claude Fable 5 seldom calls it. The other is a tool definition whose `input_schema` is an object listing one `string` property, `message`, under `required`. Its name is `send_to_user`:

```json
{
  "name": "send_to_user",
  "description": "Display a message directly to the user. Use this for progress updates, partial results, or content the user must see exactly as written before the task finishes.",
  "input_schema": {
    "type": "object",
    "properties": {
      "message": {
        "type": "string",
        "description": "The content to display to the user."
      }
    },
    "required": ["message"]
  }
}
```